A site blocked by the user's network settings can now be handled in two ways in Claude Code, Anthropic's agentic coding tool. Claude can ask the user to allow that site, or it can get the same thing from an official source that is allowed. Version 2.1.346 brought this improvement, which applies to cloud sessions.